**Claude knows who my manager is in chat, but my Cowork task had no idea. I thought memory was shared?**

It is shared only when Claude Cowork runs in the cloud. Cowork sessions that run locally on your computer don't use memory, so check where your task ran.

With Cowork in the cloud, sharing goes both ways. What Claude remembers from your chats is available when you hand it a task, and what comes up in the task carries back to Chat. Ask cloud Cowork to draft an update for your manager, for example, and it already knows who that is and how they like updates written.

Claude Duet, a research preview for Pro, Max, and Ultra plans, also uses your memory and adds to it.